**Format instructions for Claude: show, don't just tell**

"Show, don't just tell" is the advice for cases where Claude does not follow the format you had in mind. In that situation Claude has understood what you want but not how you want it presented. There are two ways to close the gap. One is to include an example of the format in your prompt. The other is to describe the structure explicitly, with an instruction like "Use bullet points with bold headers for each section."